**Q: I assumed every `events/*` call in MCP needs an `Mcp-Name` header over HTTP. What do I put there for `events/list`?**

Nothing: leave the header off. In the MCP Events extension proposal (SEP-3415, created 2026-10-05), `Mcp-Name` mirrors `params.name`, the event name. The `events/list` method, which a client uses to discover a server's event types, has no `params.name`, so it carries no `Mcp-Name` header over Streamable HTTP. The requirement applies to `events/poll`, `events/stream`, `events/subscribe` and `events/unsubscribe`.

You still set `Mcp-Method` to the JSON-RPC method name, as you do for every request:

```http
POST /mcp HTTP/1.1
Mcp-Method: events/list
```